Salesforce in Claude, a plugin for Claude on Team and Enterprise plans, supports four kinds of sales work according to the claude.com changelog. Users can research accounts, get ready for calls, check their pipeline, and update Salesforce. All four are done from Claude, so the plugin covers both looking up information and writing changes to Salesforce.